Someone who files a bug report or a feature request against Anthropic's reference kit for running an on-call with Claude should not count on a fix or on the feature being built. Nobody monitors the repository's issues or pull requests, which is why the README declines to guarantee either outcome. These are the support terms of the On-Call Kit (anthropics/oncall-kit), which is offered AS IS.